**We run Claude Code through Amazon Bedrock. I figured every feature works the same whichever provider you use, but `computer-use` is missing from `/mcp`. Is it a config problem?**

It's a provider limit. Computer use in the Claude Code CLI, the feature that lets Claude open apps, click and type on a Mac, isn't available with third-party providers such as Amazon Bedrock, Google Cloud's Agent Platform or Microsoft Foundry. You have to be authenticated through claude.ai for the `computer-use` server to appear. Your claude.ai plan must also include the feature (Pro, Max or Ultra, or Team or Enterprise in public beta), and you need macOS 14 or later and an interactive session.